Before linking a teaching resource library to Claude, a modern languages teacher pauses over a simple question: will the organisation on the other end keep anything about him or his classes?

For the Oak National Academy connector, the Claude marketplace listing addresses this under the heading "Safe and in your control." Oak's statement reads: "Oak does not store your personal data or your pupils' information through this connection."

The claim is Oak National Academy's own, and it has a defined scope. It covers two kinds of information, the user's personal data and pupils' information, and it describes what Oak does through this connection to Claude. With that answered, he can select "Add to Claude" on the listing to bring Oak's free resources for England's national curriculum into his conversations.